# Questions and answers: safeguards in the tres-rollup-rules skill

The tres-rollup-rules skill belongs to the TRES Finance plugin for Claude Code. It proposes and creates rollup rules, each of which replaces many repetitive sub-transactions with one aggregated entry per day or month.

**Can a rule be created without the user's consent?** The skill forbids it. At Step 4, User Review, Claude is told to present four options and wait: approve all proposed rules, approve some by number, give feedback for a new analysis, or cancel so that no rules are created. Explicit confirmation is required before any creation.

**How is an AI-created rule marked?** Claude is instructed always to send `createdBy: "AI"`, which attributes the rule to AI in the audit trail.

**Does a rule get an end date?** Only when the user wants it bounded. Otherwise `startDate` and `endDate` are omitted and the rule is open-ended. When both are given, the TRES Finance server requires `startDate` to precede `endDate`. Other unused optional filters are likewise left out of the `rule` object and are not sent as `null`.

**Can a pending rule be changed in place?** Yes, by passing a top-level `ruleId: <id>` for a rule in PENDING status. Pending rules may be auto-approved after a delay, however, so the edit can race with activation. The skill prefers new rules and edits a pending one only on the user's explicit request.

**What stops a duplicate?** The server rejects a rule whose `rule` JSON is identical to one the organization already has. The create mutation also re-checks matching transactions and overlaps and returns them as `validationIssues`, which gives the server the last word even after the tres-rollup-review gate.